`has_more` and `next_page` are the pagination fields in a response from the Claude API's List Compliance Groups endpoint, `GET /v1/compliance/groups`. The boolean `has_more` reports whether more records exist beyond the current result set. The `next_page` field, a string or null, holds the token that retrieves the next page when passed as the `page` query parameter. Clients should treat that token as an opaque string.